A data scientist opens a new Claude Code session on her team's repository and finds a scratch CSV and some plots that Claude generated in a session last week. She never committed them and expected an empty slate.

This is normal behavior on a runner, the process that executes cloud sessions in a Claude Code self-hosted environment (public beta on Team and Enterprise plans). At `--capacity 1`, the runner fetches the requested ref into its clone, detaches `HEAD` and resets hard. When the runner keeps that clone between sessions, untracked files from earlier sessions of the locked owner, the account the runner serves, remain in it after the reset.

If the team wants clean starts, its operator can run each runner in a fresh container that is destroyed on exit, with `--capacity 1` and the default `--drain-grace-sec 0`, and build the clone into the image so that no disk is reused.